To learn which admin-managed groups can edit a Claude artifact once its sharing has been updated, look at the sharing event in the Claude API's compliance activity feed (GET `/v1/compliance/activities`). That event reports every group grant in force after the update, not only the grants that were added, and it identifies groups by their `rbac_group_…` IDs. An empty list means that no group's members have edit rights. The event type is `claude_artifact_sharing_updated`, and the field with the editing groups is `write_group_ids`, whose view-access counterpart `read_group_ids` follows the same standing-grant rule.